When a friend tries Yuki's notebook, he stalls at once: he doesn't know which Python version to use, where to get a key, or what he should already know. Yuki, a hobbyist developer, wants a checklist for the part that comes before the main work.

The cookbook-audit skill in the anthropics/claude-cookbooks repository, which audits Anthropic Cookbook notebooks, requires a Prerequisites & Setup section containing:

- Required Knowledge: the technical skills needed.
- Required Tools: the Python version, and API keys with links.
- Recommended: optional background that helps.
- Setup: step-by-step instructions with explanations.

Setup uses `%%capture` for pip installs so their logs are suppressed, uses `dotenv.load_dotenv()` rather than `os.environ`, and defines a `MODEL` constant at the top. Yuki adds all four parts and explains each setup step before its cell.